A freelance developer with her banks connected to Claude has an idea: have a spending summary run automatically every Monday, or pull transactions into a script from her terminal.

Her accounts are linked through Personal Finance, Claude's beta on Pro, Max, and Ultra plans in the US, and its current limits rule out both plans. Claude can't use linked accounts in scheduled tasks, in Cowork tasks, or in Claude Code. Projects are uncertain as well, since Claude may not be able to use the accounts in one.

What does work is asking directly. She can type her question on the Personal Finance page or in a regular chat started outside a project, for example "Where did my money go last month?" In such a chat, Claude can show tables and make plain text files such as .csv files.